**Worked example: a Claude Tag session missing from a filtered list**

An administrator at a Claude Enterprise organization reads that, as of Anthropic's November 3, 2026 announcement, the Compliance API returns transcripts of Claude Tag sessions started in Slack, in beta. The feature is aimed at security and legal departments, and it lets work handed to Claude in Slack join chats and Cowork sessions in the same compliance review.

To try it, the administrator picks a colleague who started a Claude Tag session by mentioning Claude in Slack. The administrator requests a session list filtered by `user_ids[]` for that colleague, and the session does not appear. There are three things to check.

**Is the organization eligible?** It is, because the beta covers Claude Enterprise organizations.

**Is the access set up?** The request used the organization's existing Compliance Access Key with the `read:compliance_user_data` scope. That is the whole requirement, since nothing else has to be turned on for Claude Tag transcripts.

**Does the filter fit the session?** This is the cause. The colleague wrote the mention, but the Compliance API does not treat the resulting session as the colleague's. Sessions started by a mention belong to Claude's agent rather than a person, and a list filtered by `user_ids[]` omits them.

The administrator concludes that the key and scope are correct and that the filtered list behaved as Anthropic describes. For a review that spans chats, Cowork sessions and Slack, a list filtered by `user_ids[]` will not show the Claude Tag sessions that began with a mention.